**Q: I've built agents before and always put the success criteria straight into the system prompt. Why does launch-your-agent give them their own files?**

In the launch-your-agent skill's account of Claude Managed Agents, the architecture has a brain (model plus harness), hands (the sandboxed execution environment) and a session (the persistent event log). The skill describes the Outcome grader as the thing Claude Managed Agents adds beyond those three. An Outcome defines what "done" looks like through a rubric, a grader and an iteration bound. For that reason, the skill's build kit treats `outcome.md` and `evals/` as first-class files rather than prompt text. The interview's questions about what "done" means (Q2) and about evidence (Q2b) are what feed the grader.